Worker logs are the place to diagnose memory store problems in a Claude Managed Agents self-hosted sandbox. The SDK `EnvironmentWorker` (Python, TypeScript, Go) downloads attached memory stores and syncs them in the background, and it logs mount and background-sync failures rather than reporting them to the session. If a store can't be mounted when the worker claims a work item, the worker fails that item. The session then emits no error event and sits `idle` with the `requires_action` stop reason.